**Mac permissions for agents working in the background**

Lena, a freelance designer who builds websites on a Mac, lets Claude Code agents work in the background while she meets clients. She opened the Privacy & Security settings to see which entry belonged to those agents, and she wondered whether she would have to grant access again after each upgrade.

Claude Code 2.1.153 (May 28, 2026) addressed both points on macOS. It made background agents appear under the name "Claude Code" in Privacy & Security, and it made them keep their permission grants across upgrades. On that release, Lena would look for the "Claude Code" entry, and what she granted there carried over when Claude Code was upgraded. The change was specific to macOS.